**The organization webhooks `list()` method in Python**

`list()` on `client.beta.organization.webhooks` returns your organization webhook endpoints (Claude API, beta) in the Python SDK. The example uses an Admin API key from `ANTHROPIC_API_KEY` and prints each endpoint's ID, URL, and state:

```python
import anthropic

client = anthropic.Anthropic()

endpoints = client.beta.organization.webhooks.list()

for endpoint in endpoints:
    print(f"{endpoint.id}: {endpoint.url} ({endpoint.state})")
```

When the organization has registered no endpoints, the API's response is `{"data": [], "has_more": false}`.